For a hotel chain's Slack, a developer drafts a script that copies the same Claude configuration into the channel of every property. The plan is to rerun it whenever head office changes its mind.

The copying is unnecessary. Claude Tag settings, which control whether Claude is on in Slack and how it behaves, are inherited by default. A channel takes them from its workspace and from the organization's Slack defaults. An organization owner sets those defaults in claude.ai.

When a property's channel should follow the workspace and the organization, the right move is to leave the setting alone. The developer should use the Claude Tag API (beta, Claude Enterprise organizations only) on a channel just for settings that must differ, such as turning Claude off in a single property's channel by setting `enabled` to `false`.